The Kubernetes MCP Server, listed in the Claude plugin marketplace on claude.com, includes three tools for Helm charts, the packages that Helm deploys to Kubernetes. They are named as follows:

```
install_helm_chart
upgrade_helm_chart
uninstall_helm_chart
```

These sit alongside the server's kubectl tools. The same listing treats Helm v3, installed and in the PATH, as an optional prerequisite.